**Add key in the Claude Console (Claude Platform CMEK)**

**Add key** sits under **Encryption keys** on the Claude Console's Data retention page, and it begins adding a customer-managed encryption key (CMEK) on Claude Platform. For a key stored in Azure, click it, type a **Display name**, choose **Azure Key Vault**, and click **Continue** to reach the key details. Should **Encryption keys** be missing from the page, pick **Organization** in the dropdown menu at the top.